Jen Huhn, monetization PM at Descript, is quoted in Anthropic's Claude Tag guide for startups (November 2026) on self-serve data: "The promise of business intelligence has always been self-serve for business users. I'd never seen it actually realized until we had Claude Tag set up with immense context for our data." Descript is an AI-powered video editing platform, and Claude Tag is Anthropic's product that lets a team tag Claude in Slack channels.